Developers at Kwame's company tend to choose the top effort setting for every job, and he has been asking them in stand-ups to stay at high or below. Claude Desktop on third-party (3P), where an administrator's configuration decides which effort levels users can choose, lets him enforce that limit instead.

The cap is `maxEffort`, and it is set for each model separately, inside that model's object entry in the `inferenceModels` list:

```json
{
  "inferenceModels": [
    { "name": "claude-sonnet-5", "maxEffort": "high" },
    { "name": "claude-opus-5", "maxEffort": "high" }
  ]
}
```

With these entries, the **Effort** control offers low, medium, and high for Claude Sonnet 5 and the same three levels for Claude Opus 5. An entry in `inferenceModels` can be a plain ID string or an object. Kwame needs the object form, with the ID in `name`, for each model that he wants to cap.